**Moving a receiver to a new address without creating a second endpoint**

To point existing organization events at a different URL, include the endpoint's ID in the path. Creating and updating an organization webhook endpoint (Claude API, beta) both use `POST` in the Admin API, and the ID is what separates them. `POST /v1/organizations/webhooks/{webhook_endpoint_id}` edits `url`, along with `name`, `description`, `enabled_events`, or `state`. Without the ID, `POST /v1/organizations/webhooks` makes a new endpoint. On the ID path, `GET` fetches the endpoint and `DELETE` removes it.